**Compliance API workloads that meet a limit of their own**

Deleting projects or files in the new projects experience can use up a separate delete budget held by your parent organization. Listing remote (cloud) sessions with `order_by=updated_at` runs into a lower limit, the remote session endpoints in general carry a second request budget, and Security posture has its own lower limit. These exist besides the Claude Compliance API's shared 600 requests per minute and are likewise counted for each parent organization. Exhausting any of them yields a 429 Too Many Requests response.